# What to look at before pressing enter: the prepare and apply steps of an MCP tunnel upgrade

After a Claude Enterprise MCP tunnel release passes verification and any self-built images are rebuilt, four things deserve a second look.

**The name of the Helm install.** Compare the install you are naming with the earlier versions. Chart 3 must not land on a research preview install of chart 2, and Argo CD or applied `helm template` output would let the replacement happen without objection.

**The images in the rendered chart.** Run this where `values.yaml` lives, with the verified chart version and digest both filled in:

```bash
helm template mcp-tunnel \
  oci://us-docker.pkg.dev/anthropic-public-registry/charts/tunnel:<chart-version>@<chart-digest> \
  -n mcp-tunnel \
  -f values.yaml > rendered.yaml
```

Go on only when each `image` in `rendered.yaml` has a digest that you verified or built for this release.

**The two image variables on Docker Compose.** `PROXY_IMAGE` and `TUNNEL_CLIENT_IMAGE` in `.env` are decided one at a time:

| Image | Action |
| --- | --- |
| Just rebuilt on the new release with a forward proxy's CA, and pinned | Keep it |
| Any other image | Set the new digest |

The daily renewal also runs the image in `PROXY_IMAGE`, which is why a digest that you neither verified nor built has no place in these variables.

**The way the change is applied.** A Kubernetes install applies the new release's chart version and digest, and you record the pair because later changes depend on it. On Docker Compose, ask whether a single host has to keep serving. If it does, apply the change with the no-gap procedure. Otherwise the regular procedure applies.